After moving to a frontier Claude model, the first job Anthropic suggests is checking existing prompts, skills and tool descriptions for common anti-patterns. That covers the working directory, including Claude API application code and Claude Code configuration like CLAUDE.md and skills, and the command is `/claude-api prompt-audit`. A developer who wants a cost audit of a Claude API application reaches for `/claude-api cost-optimize`. One who has an evaluation and wants an iterative search over cost and performance uses `/claude-api hillclimb`. All three run in Claude Code through the claude-api skill.